**Why `/deploy` runs your own skill rather than the repository's**

A repository commits a `deploy` skill in `.claude/skills/`, yet typing `/deploy` in Claude Code runs different instructions. One cause is a skill folder of the same name in `~/.claude/skills/` on your machine, which takes the command ahead of the project's copy. That home-directory copy would in turn lose to a `deploy` skill that an organization deploys through the managed settings directory. The rule for same-named skills is enterprise over personal, and personal over project.